**Design note: what a Ruby service creates once and what it creates per request on Claude Managed Agents**

A review service built on Claude Managed Agents handles two kinds of object with different lifetimes. The agent holds the model, system prompt and tools, and it is reusable and versioned. A session is started from an agent and an environment that already exist. The Ruby SDK keeps both under the `client.beta` namespace.

*Setup, run once.* The agent is created outside the request path, and its `id` and `version` are stored. The model is written as a Symbol, and the prompt keyword is `system_:`, whose trailing underscore avoids shadowing `Kernel#system`.

```ruby
require "anthropic"
client = Anthropic::Client.new

environment = client.beta.environments.create(
  name: "my-dev-env",
  config: {
    type: "cloud",
    networking: {type: "limited", allow_package_managers: true, allow_mcp_servers: true}
  }
)

agent = client.beta.agents.create(
  name: "Coding Assistant",
  model: :"claude-opus-5-6",
  system_: "You are a helpful coding assistant.",
  tools: [{
    type: "agent_toolset_20260401",
    default_config: {permission_policy: {type: "auto"}},
    configs: [
      {name: "web_fetch", enabled: false},
      {name: "web_search", enabled: false}
    ]
  }]
)
```

*Request path, run each time.* The session refers to the stored agent through a typed hash:

```ruby
session = client.beta.sessions.create(
  agent: {type: "agent", id: agent.id, version: agent.version},
  environment_id: environment.id,
  async_tools: {type: "enabled"},
  title: "Quickstart session"
)
puts "Trace: https://platform.claude.com/workspaces/default/agents/sessions/#{session.id}"
```

*Why the version is stored.* An agent object is immutable per version. When an update changes the agent, the platform produces a new version and the earlier one is not edited, so an ID together with a version number identifies one fixed configuration.

*Logging.* Each request writes out its trace link, which is built from `session.id`. The `default` segment of that URL is correct only for an API key in the Default workspace. A key from any other workspace needs that workspace's ID in its place.